Someone working in the Claude Desktop app may have a task that involves websites and prefer to stay in that window instead of moving over to the browser. They can begin the task on the desktop and let it take care of the browser work. What makes this possible is having Claude in Chrome, the extension that lets Claude operate web pages, installed together with Claude Desktop. In Team and Enterprise organizations, an owner has the ability to turn this behavior off for members.